Access to async tools in the Claude Messages API depends partly on the organization that sends the request. Where HIPAA readiness is enabled, the feature is unavailable, so a conversation can go on only with ordinary tool calls that each have one final result and with no wait tool in `tools`. Removing the wait tool invalidates the prompt cache from the start. A request that still uses async tools gets the 400 error `not available for HIPAA-configured organizations`.